`esptool`, the tool that the m5-onboard skill in Anthropic's cwc-makers plugin uses to flash M5Stack ESP32 boards, is a pip dependency and is intentionally not vendored. It is licensed GPLv2+, and leaving it in the user's pip-managed environment keeps the repository cleanly Apache-2.0. The skill declares it in `requirements.txt`, checks that it can be imported, and runs it as a subprocess:

```python
importlib.util.find_spec("esptool")
[sys.executable, "-m", "esptool", ...]
```

The first line is the import check, and the second is the subprocess form.